A long-running job that federates into Anthropic's Admin API meets the single-use rule at two moments: when a new process starts, and when the SDK or `ant` CLI refreshes its access token before expiry. At either point, the JWT on disk must be one that hasn't been presented yet. The cause is the `jti` claim, found in GitHub Actions tokens; workload identity federation, by default, takes a JWT bearing it once. Keeping the file at `ANTHROPIC_IDENTITY_TOKEN_FILE` freshly written ahead of both events is the workload's job.